**Pull Request Description: Parameterize the Activity Feed Window**

**Summary.** This change adds a cURL step that reads one time window from the Compliance API Activity Feed. The scheduler supplies two timestamps, such as `2026-04-20T07:00:00Z` and `2026-04-20T08:00:00Z` for a one-hour window.

```bash
curl --fail-with-body -sS -G \
  "https://api.anthropic.com/v1/compliance/activities" \
  -H "x-api-key: $ANTHROPIC_COMPLIANCE_ACCESS_KEY" \
  -H "anthropic-version: 2026-10-21" \
  --data-urlencode "created_at.gte=$WINDOW_START" \
  --data-urlencode "created_at.lt=$WINDOW_END" \
  --data-urlencode "limit=5000"
```

**Request shape.** The call is a GET, and `-G` with `--data-urlencode` sends the parameters URL-encoded in the query string.

**Credentials.** The step uses a Compliance Access Key. An Admin API key would also be accepted. In both cases the key needs `read:compliance_activities`.

**Bounds.** The scheduler sets each run's `WINDOW_START` to the preceding run's `WINDOW_END`. Because the lower bound uses `gte` and the upper bound uses `lt`, a record stamped exactly on a boundary belongs to one window only, and consecutive windows leave no gap. The scheduler also holds `WINDOW_END` at least 1 minute behind the current time, so that the activities in the window have become queryable.

**Known limits, to be handled before release.**

- *Late indexing.* An activity that is indexed after its window has closed will not show up in any later tiled window.
- *Paging.* A response with `has_more: true` means the window might extend past one page. The follow-up will either send the response's `last_id` as `after_id` until `has_more` is `false`, or shorten the window.

**Reviewer note.** The loader depends only on `Activity` objects. Cursor-driven incremental reads, the other consumption pattern, deliver identical objects and differ in what the client persists between calls, namely a saved cursor.